**REVIEW.md (anthropic-sdk-csharp): C# constructs not to report**

`REVIEW.md` in anthropics/anthropic-sdk-csharp, the Anthropic SDK for C#, tells reviewers to leave three constructs alone. One is a null-forgiving `!` in `src/Anthropic.Tests`. Another is this directive around an `[Obsolete(..., true)]` override on a platform client, meaning a class deriving from `AnthropicClient`:

```csharp
#pragma warning disable CS0809
```

The third is a target-framework `#if` with no `#else` that only adds an overload, or passes an argument `netstandard2.0` lacks.